"Within the reference" or "outside the reference" is how risk and drift figures are meant to read in this review; a good-or-bad label is ruled out. The wording follows from a limit on scope: deciding whether a portfolio is suitable, or making a legal determination, is not Claude's job here. Claude lays out the drift, the tax impact and the purpose of each change, and the advisor does the weighing. That limit is set by the portfolio-rebalance-review skill of Anthropic's Claude for Financial Advisors plugin.